**Q: I keep seeing the name Caylent next to Claude. Who are they, and what is "Accelerate"?**

Caylent is a North American cloud consultancy that helps more than 1,200 customers build and run their systems on Amazon Web Services (AWS). It is an AWS Premier Tier Services Partner, and its work centers on getting customer systems onto AWS and modernizing what already runs there.

Caylent Accelerate™ is the agentic delivery system the company built, meaning that AI agents carry out the stages of the delivery work. It runs hundreds of Claude instances in parallel. According to Anthropic's Caylent case study, it finishes migrations in days instead of months.